**Q: We've been refactoring for a few months, and I suspect our CLAUDE.md no longer describes the code accurately. Which part of Anthropic's CLAUDE.md Management Plugin should I reach for?**

Use `claude-md-improver`, the skill in the CLAUDE.md Management Plugin from Anthropic's `claude-plugins-official` repository. Its purpose is to keep CLAUDE.md aligned with the codebase, and it does this by auditing your CLAUDE.md files against the codebase's current state.

Codebase changes are its trigger and periodic maintenance is its intended use, so a stretch of refactoring is the kind of situation it fits. The plugin's other tool, the `/revise-claude-md` command, has a different job: it captures learnings at the end of a session that revealed missing context.